**The O'Reilly plugin for Claude has just a single tool, correct?**

Correct. The O'Reilly plugin's page in the Claude marketplace has a Tools heading with one entry under it:

```
search_oreilly_content
```

A tool is a named function that a plugin makes available for Claude to use. No separate tools appear for books, video courses, upcoming live events or curated learning plans, although the listing says users get recommendations across all of those formats. The plugin connects Claude to O'Reilly's catalog of technical and professional skills development resources, and `search_oreilly_content` is the only tool its listing names.